A chat window for a bicycle repair shop has two controls: one sends a customer's message and one interrupts the assistant. Its developer, Yusuf, wants to know whether pressing either will bring up the working environment when it isn't running.

Both controls go through Send Events in the beta Bedrock API, documented in the Claude Platform docs:

```
POST /anthropic/v1/sessions/{session_id}/events
```

This request sends events to the session named by `{session_id}`. If the session has no running sandbox, the request tries to start one. The exception is a request that holds only `user.interrupt` events. For Yusuf, an interrupt sent by itself makes no attempt to start the sandbox, while a message does, and so does an interrupt bundled with any other event.